**Connecting late means missing the live text**

Mei's support console opens a helper agent's stream only when an operator clicks its tab. Operators report seeing no live text for the reply in progress, and her reconnect button doesn't bring it back.

Claude Managed Agents event deltas (beta header `managed-agents-2026-04-01`), the fragments that preview text as it is generated, have no replay. A connection opened after a model request started receives no deltas for that in-flight request, and reconnecting never replays deltas that were missed.

The fix is to connect earlier. Mei's backend should read the session-level stream and, as soon as a `session.thread_created` event arrives, open the child's stream using its `session_thread_id`, with `event_deltas=["agent.message"]`. Attaching at that moment catches the child's work from its first response onward. In the Python SDK, that call is `client.beta.sessions.threads.events.stream`, and `event_deltas` on it needs `anthropic>=0.118.0`.